A new hire at a subtitle-editing software company commits work from Claude Code every day, but the onboarding tracker shows no sessions for her. Her mentor has already checked the spelling of her email address twice.

The tracker reads the Claude Code Analytics API, and that API tracks only Claude Code usage on the Claude API. She signed in with her own Max plan. When someone signs in to Claude Code with a Claude subscription, such as Pro, Max, Team, or Enterprise, the usage is attributed to their claude.ai organization, and this API doesn't return it.

Her activity has to come from another tool. OpenTelemetry export works on any plan, including Max. The Analytics dashboard in claude.ai is available on Team and Enterprise plans, and the Claude Enterprise Analytics API serves only Claude Enterprise organizations.